**Q: Can I promise my manager we'll have Enterprise Frontier Safeguards by Friday if I apply today?**

Don't promise that, because review of an Enterprise Frontier Safeguards (EFS) application can take several weeks. That applies to applications from Claude Platform, Claude Platform on AWS and Claude Models on Google Cloud (Anthropic managed). Approval also depends on who you are: the program is for established organizations that Anthropic can verify from public records.

Your manager should know two more things. EFS is in beta. It is available under your company's agreement with Anthropic, such as the Internal use only terms, the Commercial Terms of Service and the Service Specific Terms.